A file on disk, such as a project's `CLAUDE.md`, can be measured in Claude tokens by sending its text to the Claude API as though a user had typed it. In Python, `open("CLAUDE.md").read()` supplies the text and a message with role `user` carries it:

```python
from anthropic import Anthropic

client = Anthropic()
messages = [{"role": "user", "content": open("CLAUDE.md").read()}]
n = client.messages.count_tokens(
    model="claude-opus-5-6",
    messages=messages,
).input_tokens
print(n)
```

The Anthropic Python SDK method that takes this list is `client.messages.count_tokens`. Its `input_tokens` value is specific to the model named, which should be the inference model.